Customers who deal with a small business's AI automation should receive outputs that were reviewed first, get honesty about AI's part in the process, and have a clear way to reach a person. Claude Academy's AI Fluency for Small Businesses course groups these three habits under one dimension of the 4D Framework. Of the four dimensions (Delegation, Description, Discernment and Diligence), the one they put into practice is Diligence.